**Fallback models for refused requests**

A fallback model is a second model on which a Claude API request is retried after a refusal. The Messages API marks a refusal with the `stop_reason` value `refusal`, which means Claude declined to respond, and the application should read `stop_details` on that response. The retry can take place in either of two locations: server-side, or in the client code that the developer maintains.